**A passing hash check is not proof of safety**

An eval run that starts without complaint in `/claude-api hillclimb` shows only that the hashed files match the last approved state. Code under `node_modules/` may differ, the interpreter or SDK may be another version, and files missing from `harness_paths` may have been rewritten. An agent with the user's full write access is contained by the scope of the runner command's allowlist entry, and the check cannot stop it. For teams tuning a Claude-powered app, the scaffold's harness-integrity gate is a change detector only.